Omar, an operations manager at a brokerage, is angry at someone who mocked his question in an issue on anthropics/claude-for-financial-advisors, Anthropic's GitHub repository of Claude Cowork workflows for advisors. He has found that person's home address and is tempted to post it along with a sharp insult.

Both moves fall under what the repository's Code of Conduct lists as unacceptable. Publishing others' private information without explicit permission is on the list, and so are trolling, insulting or derogatory comments, and personal or political attacks. The list also covers harassment, intimidation or discrimination in any form, as well as public or private harassment, so moving the fight into direct messages would not make harassment acceptable. A final item catches "other conduct that could reasonably be considered inappropriate in a professional setting." The mockery that provoked Omar may itself count as an insulting or derogatory comment.